**`--server-url`, `--transport` and `--header` in the MCP Inspector**

These three `mcp-inspector` options describe a connection to an HTTP or SSE MCP server. `--server-url` gives the server's address. `--transport` accepts `http`, which means Streamable HTTP, and `sse`. The optional `--header` adds a header to the connection.

```bash
mcp-inspector --server-url https://api.example.com/mcp --transport http \
  --header "X-Tenant: acme"
```

With this command the MCP Inspector connects to `https://api.example.com/mcp` over Streamable HTTP and sends `X-Tenant: acme`.